**I keep seeing "semantic" and "lexical" search mentioned together in RAG material and I've been treating them as two names for the same thing. Are they different?**

They are two separate methods, and a hybrid retrieval-augmented generation (RAG) search uses both. Semantic search relies on embeddings and vector databases, and it matches a query to chunks by meaning. Lexical search is classic text search, and it matches by exact terms.

The difference shows with an identifier like "INC-2023-Q4-011". Semantic search may return a section of similar meaning that never mentions the ID, whereas lexical search looks for the term itself. Anthropic's Claude with Google Cloud's Vertex AI course implements the lexical side with the BM25 algorithm and merges the results of both searches.